An analyst at an engineering consultancy sees two different numbers for what a departed colleague left shared in Claude and assumes one of them is a bug. Both come from the `org_user_shares_retained` activity of the Claude Compliance API (`GET /v1/compliance/activities`), which is recorded when a member leaves or is removed and the shares they had made are kept. The two numbers measure different things. `resource_count` counts the distinct resources that are still shared. `share_count` counts the shares kept across those resources, one for each audience a resource is shared with, so a single project shared with three audiences adds one resource and three shares. Both counts stop at the same fixed limit. When the boolean `truncated` is true, he should read each of them as a lower bound, not an exact total.